**I tried adding a big batch of plugins to a Claude Tag Bundle in one go and got a 503. My plan is to send them in small chunks, each containing only the new plugins. Sound right?**

Splitting is right, but chunks holding only the new plugins would lose data. In the Claude Tag API (beta, for Claude Enterprise organizations), every plugins request replaces the Bundle's entire plugin list. It does not append. A chunk with just the new entries would drop whatever was already there.

Read the Bundle's current list, then send that list with a few more plugins added. Repeat, each time sending the current list plus the next few, until all the plugins are in.